**Budgeting requests across several jobs**

*We have three separate jobs hitting the Claude Enterprise Analytics API: one for costs, one for user activity, one for connectors. Does each endpoint get its own allowance?*

They all draw on one allowance. The default limit is 60 requests per minute, counted across every endpoint in this API, and it applies to the organization as a whole rather than to each key. Your three jobs therefore share those 60 requests, whether they use one Analytics API key or separate ones. Staggering their schedules keeps them from competing. If 60 per minute is too little for your use case, contact your Anthropic account team to discuss adjusting the limit.